**Q: Which platforms does the Coupler.io plugin for Claude pull from, and what does it do with the data?**

Its Claude marketplace listing names four platforms as examples: Google Ads, Facebook, HubSpot and Salesforce. They are introduced with the words "platforms like," so they illustrate the range and are not a complete list; the same listing refers to hundreds of sources. As for the data, the listing says that the plugin fetches raw data from such platforms and transforms it into "actionable intelligence." The stated aim is "smarter, faster decision-making with accurate, up-to-date business information." Those benefits are the listing's own description of the Coupler.io plugin.